Hannah, a developer at an architecture studio, wants everything Zoom's AI produced for a design review gathered into a single dated record: the recap, the spoken text and the side-panel chats.

The compliance archival pattern in the partner-built Zoom plugin's AI Companion Integration guide (anthropics/knowledge-work-plugins) does this. It fetches the summary, transcript and AI Companion conversation archives in parallel with `Promise.all`, then saves them to a compliance store alongside the meeting ID and an `archivedAt` timestamp:

```javascript
async function archiveMeetingAIContent(meetingId) {
  const [summary, transcript, archives] = await Promise.all([
    getMeetingSummary(meetingId),
    getMeetingTranscript(meetingId),
    getConversationArchives(meetingId)
  ]);
  
  await complianceStore.save({
    meetingId,
    summary,
    transcript,
    aiConversations: archives,
    archivedAt: new Date()
  });
}
```

The three helpers wrap Zoom's meeting summary, Cloud Recording and Conversation Archives endpoints. The pattern passes `meetingId` to all three, although the guide defines `getMeetingSummary` with a `meetingUUID` and `getConversationArchives` with a `userId`.